Chad Bockert, SVP of the AI Transformation Office at World Wide Technology (WWT), commented on how widely employees took up Claude. Anthropic's case study quotes him: "I don't think we fully anticipated the adoption that we would see across the workforce with Claude, especially around Cowork." Cowork here is Claude Cowork, which WWT gave every employee in April 2026 along with Claude Code and Claude's premium models.